The Configure Memory listing in the Claude marketplace carries a warning about what not to store. Users are told to keep passwords, payment and health details, government IDs and other people's private information out of their Configure profile. That profile is the memory that goes with a user between AI assistants and that Claude can read, search and save to through the plugin.